`anthropic_beta_skill` is the resource in the Anthropic Terraform provider that manages a Claude skill (a directory of files with `SKILL.md` at its root) as the beta version of `anthropic_skill`. Destroying this resource deletes every published version of the skill. Replacing it has the same effect, so a change that forces replacement removes the earlier versions as well as the newest one.